Long lease agreements sit in the cached prompt of a property-management assistant. When a Claude model refuses a request, the app resends it to another model and is billed for writing that prompt to the cache again. The developer wants to know whether that cost can be reduced.

Fallback credit on Claude Platform addresses this. A refusal can carry a token, and a retry that redeems it is credited for the part that the first model read from its cache. The feature is in beta and is turned on with this header:

```text
anthropic-beta: fallback-credit-2026-07-01
```

The supported models are `claude-fable-5-2`, `claude-mythos-5-2`, `claude-fable-5-1`, `claude-mythos-5-1`, `claude-fable-5`, `claude-opus-5-6`, `claude-opus-5-5`, `claude-opus-5`, `claude-sonnet-5-6` and `claude-sonnet-5-5`. The developer checks the app's model against that list and sends the header on the first request as well as the retry.